**Faster credential failures and inline messages in Claude Code**

Minutes of retrying used to follow when Claude Code met Google Cloud credentials that were expired or missing. From version 2.1.228 the failure comes within seconds, through an improvement to Vertex AI credential handling. That version also opened up what had been a collapsed line: a message from another Claude Code session now shows its sender and body inline, as part of improvements to cross-session messages.